The `NobodyHardDeletesSlabVersions` deny, written by the Enterprise Frontier Safeguards (EFS) Terraform file into a customer-held Amazon S3 bucket's policy, applies to every principal:

```hcl
{
  Sid       = "NobodyHardDeletesSlabVersions"
  Effect    = "Deny"
  Principal = "*"
  Action    = "s3:DeleteObjectVersion"
  Resource  = ["${local.bucket_arn}/slab/*", "${local.bucket_arn}/safeguards-data/slab/*"]
}
```

While it stands, no request can permanently remove an object version in those two folders of retained data. Lifecycle rules are unaffected and keep removing versions. Anyone who needs to empty the bucket has to take this statement out of the policy beforehand.